Before a sprint planning meeting, Tomás has to estimate a feature for his team's study-planner app: a student types "quiz me a week from Thursday," and the app schedules a notice. His first draft lists a single ticket, "ask Claude to do it."

The estimate is too small. According to Claude Academy's "Building with the Claude API" course, getting Claude to handle a reminder request phrased as "a week from Thursday" takes 3 to 4 custom tools, which are capabilities the developer builds and gives to Claude. The course's reminder project builds three separate tools, one per limitation:

- **Get the current date time**, since Claude might know the date but not the exact time.
- **Add duration to date time**, since Claude isn't perfect at date addition.
- **Set a reminder**, since Claude has no built-in mechanism for reminders.

Tomás can write one ticket for each tool.